The only way a Claude model switch erases reasoning for good is for application code to delete the thinking blocks. If the code leaves them in, a move from Claude Fable 5.1 to Claude Opus 5.5 and back invalidates neither model's blocks. Two properties make this so: messages you send are never modified by the Claude API, and a dropped block doesn't register as an edit to the conversation. These rules belong to preserved thinking.